**`response.stop_reason` in a PTC agent loop (Python)**

`response.stop_reason` drives the agent loop in the Claude Cookbook tutorial on Programmatic Tool Calling (PTC), published November 24, 2025, which uses the Claude API's beta messages API. On `"end_turn"` the loop takes the text of the first `BetaTextBlock` and returns it. On `"tool_use"` it appends the assistant's content to `messages` before processing the tool calls. Input and output tokens are added to a running total after every response.

```python
total_tokens += response.usage.input_tokens + response.usage.output_tokens

if response.stop_reason == "end_turn":
    final_response = next(
        (block.text for block in response.content if isinstance(block, BetaTextBlock)),
        None,
    )

if response.stop_reason == "tool_use":
    messages.append({"role": "assistant", "content": response.content})
```